**Q: Both Google Cloud options for Claude should behave the same for web allowlists, right? Same cloud, after all.**

They don't match. For web domain restrictions on `web_search` and `web_fetch`, each one lines up with a different group of platforms.

Claude Models on Google Cloud (Anthropic managed) has the same support as the Claude API and Claude Platform on AWS: the Messages API is Available, and Managed Agents is in Beta with the `managed-agents-2026-04-01` header.

Claude Models on Google Cloud (Google managed) mirrors Microsoft Foundry. Only the Messages API is listed there, with Available status.

All models are covered in each case. An `allowed_domains` list in a Messages API request suits either option, whereas one on a managed agent's toolset points you to Anthropic managed.